Priya runs operations at a mid-sized logistics firm where planning documents, email and meetings all live in Microsoft's tools. Before each decision she spends an hour collecting files and threads to paste into Claude, and she wants to know whether Claude can reach that material itself.

On October 16, 2025, Anthropic announced two features that address this. First, Claude integrates with Microsoft 365, bringing context from documents, emails and calendar directly into conversations. Second, Claude offers enterprise search, which means searching across an organization's connected tools rather than one person's uploads. Anthropic's stated aim is that users spend less time gathering information and more time on decisions and work. At the announcement, both features were for Team and Enterprise customers, and each required an administrator's setup before Priya could use it.